**A disputed claim settled by tender and acceptance**

Suppose parties had a bona fide dispute over a claim that was unliquidated or disputed, agreed to settle it, and one side tendered performance in full satisfaction that the other accepted. Those four facts match the baseline for accord and satisfaction in the element templates of the claim-chart skill, which Anthropic keeps in its claude-for-legal repository. Where a negotiable instrument is involved the baseline rests on UCC § 3-311, and in other cases it rests on common law.